Same-day delivery of groceries and other items from local stores is the offer behind one of the plugins in the Claude marketplace. Its listing puts it this way: "Groceries and more, delivered same-day from your favorite local stores." The plugin carrying that tagline is Shipt. Anyone who wants it in Claude can go to claude.com/marketplace/plugins/shipt and select the button labeled "Add to Claude."